**Q: Once `/explore-data` has profiled my table, does it give me any idea of what to look at next?**

Yes. The last workflow step of the `/explore-data` skill, part of the data analyst plugin in Anthropic's knowledge-work-plugins GitHub repository, tells Claude to suggest 3-5 specific analyses you could run next. The skill gives five example patterns, with bracketed placeholders for column names:

- "Trend analysis on [metric] by [time_column] grouped by [dimension]"
- "Distribution deep-dive on [skewed_column] to understand outliers"
- "Data quality investigation on [problematic_column]"
- "Correlation analysis between [metric_a] and [metric_b]"
- "Cohort analysis using [date_column] and [status_column]"

A metric here is a quantitative column such as revenue, and a dimension is a categorical column used for grouping, such as region.